**When an organization's spending is paused**

If a Claude for government organization's spending from its billing account (the pool of funds it draws on) is paused, one cause to look for on the Billing page is a value of $0 set by the tenant administrator. The owner can read that value there but has no way to edit it on the page, so a change has to come from the tenant administrator. The setting is the organization's spend cap.